Statuses `401`, `403` and `422` are explained in the Glean API reference of the enterprise-search skill, part of Anthropic's claude-tag-plugins repository. A `401` or `403` points to the credential: it is either not configured or lacks access. A `422` points to the query, which is invalid because it contains unparseable operators or an unknown enum value.